**What makes a Haiku agent call the advisor again after the first time?**

*I get the initial consult. What triggers later ones?*

In Anthropic's coding prompt for Claude Haiku 4.5 executors on the advisor tool (beta), task length sets the baseline. A task longer than a few steps gets at least two calls to the stronger advisor model: one before committing to an approach, another before declaring done. Short reactive tasks, where tool output just read dictates the next action, don't need repeated calls. Beyond that baseline, the executor should call when stuck, meaning errors keep recurring, the approach isn't converging, or results don't fit. It should also call when it is considering a change of approach. The prompt is intended for predominantly coding or write-task workloads.